When a Claude Science job on a Mac or Windows PC outgrows the default cores and memory of its virtual machine, the caps can be raised from the Claude desktop app. Start in a chat that uses your computer and select **Compute**, the computer icon at the top right. Pick your computer under **Remote compute**, set a **Memory limit** and a **Processor limit**, and finish by restarting the app. Work that needs still more can move to a connected server, lab machine, or cluster.